Timestamps such as `2026-05-09T00:00:00Z`, `2026-05-16T00:00:00Z` and `2026-05-23T00:00:00Z`, seven days apart, show that the weekly cron expression `0 20 * * 5` in `America/New_York` was accepted as intended. They arrive in the response to creating a Claude Managed Agents scheduled deployment (beta), next to an `id` like `depl_01xyz`, a `status` of `"active"` and a `paused_reason`. The same `schedule` object reports `last_run_at`, and the list of next fire times is its `upcoming_runs_at` field.